**`onSubSessionUsersUpdate` and `onBroadcastMessageFromMainSession`**

`onSubSessionUsersUpdate` is an `IZoomVideoSDKDelegate` callback in the Zoom Video SDK for Windows that is called when the users of a subsession (breakout room) are updated; it receives an `ISubSessionKit*`. `onBroadcastMessageFromMainSession` belongs to the same subsession group of callbacks and is called when a broadcast message is received from the main session. It has two `const zchar_t*` parameters, `sMessage` and `sUserName`.

```cpp
void onSubSessionUsersUpdate(ISubSessionKit* pSubSessionKit) override {
    // Called when subsession users are updated
}

void onBroadcastMessageFromMainSession(const zchar_t* sMessage,
                                       const zchar_t* sUserName) override {
    // Called when receiving broadcast message from main session
}
```